`platformOverrides`, the per-operating-system object in a `managedMcpServers` entry, is ignored by older versions of Claude Desktop on 3P, which use the entry's own values. Those versions, and some later ones, also drop a local (`stdio`) entry that has no `command` of its own. Until all devices are updated, put the Windows values in the entry itself.

```json
"command": "C:\\Tools\\server.exe",
"platformOverrides": {
  "darwin": { "command": "/usr/local/bin/server" }
}
```